# Checklist: keep a copy of your data before starting fresh in Claude Enterprise

"Start fresh" is one of the two options offered when a Claude Enterprise admin claims your work email domain and your personal Claude account is due to close. It transfers nothing to the organization's Enterprise workspace. Your personal account closes and its data is deleted per Anthropic's data retention practices, so work through this list first.

- [ ] **Confirm whether you have an alternative.** In organizations with HIPAA readiness or customer-managed encryption keys (CMEK) turned on, the other option, "Bring what you can," doesn't exist. Starting fresh is required, subscriptions are handled as usual, and any export should be done before the deadline.
- [ ] **Check your account type.** Claude for Teachers and FERPA-covered accounts receive no emailed download link, so they must export and download before choosing Start fresh or before the deadline. Claude for Teachers exports from Organization settings > Data and privacy. FERPA-covered accounts export from Settings > Privacy. If exporting fails, contact Support before choosing and before the deadline.
- [ ] **Export ahead of time.** Sign in to the personal account, go to Settings > Privacy, export, and download the file.
- [ ] **Or request a link afterward.** On accounts that qualify for one, pick "Download your data" after choosing Start fresh. The link is emailed once the account closes. Use it immediately, since it lasts 24 hours and may work only once.
- [ ] **Account for the gaps.** Whichever route you take, the copy contains neither the files in your artifacts nor the original files you uploaded.
- [ ] **Treat the file as a record.** It's for your personal records only and can't be imported into the organization's workspace.